A reviewer must sign off before the member is notified: that condition is printed on an illustrative appeal review that Anthropic shows as Claude's output. In it, six policy criteria, such as at least 12 physical therapy sessions and an MRI within 90 days, are each matched to evidence and marked as met, leading to a recommendation to approve. Anthropic says Claude serves both sides of a denied claim, with stronger appeals for providers and faster processing for payers. Its healthcare page calls this use case insurance claims appeals processing.